A founder named Devi needs a revenue forecast for a board meeting, but she has never learned to write spreadsheet formulas. She also has a long strategy memo that should become slides, and a sales export she can't make sense of.

All three tasks fit code execution and file creation, the Claude feature that runs code in a conversation to produce and work with files. By chatting with Claude, Devi can get an Excel financial model with working formulas, have a presentation generated from her existing memo, and run advanced analyses on the data she uploads. Claude can also turn the results into a report with charts and visualizations. None of this requires specialized software skills on her part; she describes what she wants in ordinary language.